**Our PHP app builds a report as a string. Do we have to write it to a temp file before uploading it to Claude?**

There's no need for a temporary file. The Anthropic PHP SDK provides `FileParam::fromString()` for content that is already in memory. It takes the contents, a filename and a content type:

```php
use Anthropic\Core\FileParam;

$file = $client->files->upload(
    file: FileParam::fromString($content, 'name.txt', contentType: 'text/plain'),
);
```

In this call `$content` is your report text and `'name.txt'` is the name you give the upload. For a file that does live on disk, `FileParam::fromResource()` wraps an `fopen()` handle instead. Both go through `$client->files->upload()`, part of the Claude Files API, which is out of beta and needs SDK 0.43.0 or later when called with no beta header.